Theo is reorganizing a front-end project with Claude Code and reads every diff in his editor as it lands. Approving each file change and each new folder feels like doing the review twice.

The `acceptEdits` permission mode matches how he works. A permission mode sets what Claude can do in a session without asking, and `acceptEdits` is best for iterating on code that you're reviewing. Without a prompt, it runs reads, file edits, and common filesystem commands such as `mkdir`, `touch`, `mv`, and `cp`. Claude can create directories, move components, and rewrite files while Theo watches the results.

```bash
claude --permission-mode acceptEdits
```

He can also switch his running CLI session's mode with Shift+Tab. Writes to protected paths follow the mode's own rule for those paths, and the actions that no mode auto-approves stay outside it.